After moving his research scripts to a new workstation, Kwame, a graduate student, finds that his Claude-powered data-cleaning script dies before printing a single message. His labmates hit the same crash and keep asking him what to do.

If the exception is `CLINotFoundError`, the Python Agent SDK could not find the Claude Code CLI, the command-line process that the SDK communicates with. The suggested fix is reinstalling the package:

```bash
pip install --force-reinstall claude-agent-sdk
```

Kwame can spare his labmates the guesswork by catching the error around the `query()` loop and printing that command:

```python
import asyncio
from claude_agent_sdk import query, CLINotFoundError

async def main():
    try:
        async for message in query(prompt="Hello"):
            print(message)
    except CLINotFoundError:
        print(
            "Claude Code CLI not found. Try reinstalling: "
            "pip install --force-reinstall claude-agent-sdk"
        )

asyncio.run(main())
```